**Is there a sample rubric I can adapt for a report-writing outcome in Claude Managed Agents? Blank-page problem here.**

Yes. The rubric is what the harness grades each iteration against after a `user.define_outcome` event, and a Markdown string works. This TypeScript starter is for a competitor-pricing report:

```typescript
const STARTER_RUBRIC = `# Report rubric - starter, tune the criteria
- Output is a single \`report.md\` in /mnt/session/outputs/
- Every claim cites a source URL
- Includes a summary table with one row per competitor
- Prices are current as of the run date and each row says where it was read from
- No placeholder text, TODOs, or empty sections remain
`;
```

Its five criteria cover the file and location, citations, table structure, price freshness and completeness. They are meant to be tuned to your own deliverable. Pass the string as `rubric: { type: "text", content: STARTER_RUBRIC }`.